Capital letters, spaces and underscores have no place in the identifier of an Agent Skill for Claude, so words are joined with hyphens, as in `managing-databases`. Digits are allowed alongside lowercase letters. An author also has to keep the reserved words `claude` and `anthropic` out of the identifier, which is why `claude-tools` and `anthropic-helper` are listed among the values to avoid. These rules govern the `name` field in the YAML frontmatter of `SKILL.md`.